**Several stored activities for one control: which one is compared?**

Only one matters. Once incomparable items are set aside, group the remaining attestation activities by security control and keep the one with the latest `created_at`; some controls will have none. Compare it with the entry from the Compliance API's Security posture endpoint, treating `state` as `in_force` wherever it is `null`. The outcome is never ambiguous, because exactly one row applies. A pairing that nothing else describes becomes Look into and is flagged once for review. Match, Expected, and Look into are the verdicts of this 17-row decision table.